**Automatic calendar detection in the Common Room plugin**

To stop entering meeting details by hand in the call-prep and weekly-prep-brief skills, a user needs a calendar that the plugin can find. Detection is automatic, but it depends on a compatible calendar MCP server having been installed and authenticated by the user. Once such a server is available, it is picked up and used as the `~~calendar` connector of the partner-built Common Room plugin, published in anthropics/knowledge-work-plugins on GitHub.